**Q: My ratio columns keep throwing #DIV/0! errors. I think Anthropic's comps skill handles that with IFERROR. Is that so?**

Yes. The formula reference in the comps-analysis skill (anthropics/financial-services) uses `IFERROR` to handle division by zero, and it shows two related patterns for financial calculations:

```excel
=B7/C7                   // Simple ratio (Margin)
=IF(B7>0, C7/B7, "N/A")  // Conditional calculation
=IFERROR(C7/D7, 0)       // Handle divide by zero
```

The first is a plain ratio, as used for a margin. The conditional formula divides C7 by B7 only when B7 is greater than zero and otherwise displays "N/A". The `IFERROR` formula returns 0 when C7/D7 produces an error such as division by zero.